**Q: Claude Tag is live in our Slack. What are the actual steps to hook it up to our other tools?**

After launch, there are four steps:

1. Create an email address for Claude Tag.
2. Invite it to each tool as you would a new hire, scoped to only what it needs.
3. Create an API key as Claude Tag in each tool.
4. On the Claude Tag page (claude.ai's Organization settings › Products › Claude Tag), under `Claude’s access`, select the `Claude’s connectors` tab, which lists Claude Tag's connections, and add each key.

Finish one tool end to end before starting the next. Be aware that a service's first key is on in every channel as soon as you save it, so understand where a new connection applies before saving.